**Q: New to this, so maybe a silly worry: if I refresh the page while the assistant-ui Managed Agents quickstart is asking me to allow a bash command, I lose the prompt and the chat is stuck, right?**

No, the buttons come back exactly where they were. The pending request lives in the Claude Managed Agents session's event log, not in browser state. When the session parks on a `bash` call, the reducer in Anthropic's assistant-ui quickstart, which turns events into chat messages, stamps `approval: { id }` onto that tool-call part and sets the message status to `requires-action`. That is all assistant-ui needs to render the gate: a terminal card showing the exact command with Allow and Deny under it. Deny takes an optional note.